**Q: I'm new to embedding Zoom meetings in a website. The SDK wants a "signature" before it joins. What goes into that?**

A: The signature is a JWT that your backend server generates for the Zoom Meeting SDK for Web. The zoom-meeting-sdk-web skill, in the partner-built Zoom plugin of Anthropic's knowledge-work-plugins repository, lists six things that it encodes:

- `sdkKey`, or `clientId` for newer apps
- `meetingNumber`
- `role`, where 0 means participant and 1 means host
- `iat`, the issued-at timestamp
- `exp`, the expiration timestamp
- `tokenExp`, the token expiration

Both integration options, the full-page Client View and the embeddable Component View, need this signature. The skill warns never to expose the SDK Secret in frontend code, so the browser fetches the signature from the backend and passes it to `join()`.